**Two ways to start a Kotlin MCP client project**

An empty Kotlin application is the starting point for the Kotlin chatbot in the Model Context Protocol (MCP) tutorial "Build an MCP client", and there are two routes to it. One is the project wizard in IntelliJ IDEA. The other is the command line: create a folder called `kotlin-mcp-client`, move into it, and let Gradle set it up, answering Application for the type of project and Kotlin for the language. In Windows PowerShell, that route ends with `gradle init`:

```powershell
md kotlin-mcp-client
cd kotlin-mcp-client
gradle init
```